Under "Prioritization", the company newsletter guide in the internal-comms skill of Anthropic's anthropics/skills repository tells Claude what to focus on. The five items are company-wide impact (not team-specific details), announcements from leadership, major milestones and achievements, information that affects most employees, and external recognition or press.